A QA tester has been handed a function that wraps a helper agent, and he wonders what can be verified without running a language model at all.

The support-desk example in Anthropic's anthropics/single-agent-loop-kit repository shows one answer. In its as-tool run of 2026-10-09, the `diagnostics` subagent, which reads a device log, was changed so that it is called as a tool and returns a structured result. That tool was checked with no model by 5 tests in `tests/test_diagnose_device.py`.

The tests covered three kinds of behaviour. A call with no serial number is refused before any model call is made. An empty result is an error. A malformed result comes back marked low confidence with a caveat, and malformed covers four cases: the result is prose, it misses a field, it has a bad confidence value, or it has an extra field.